A restaurant group's house rules for Claude in Slack are sprinkled with emoji and accented dish names. The developer's form caps input at 10,000 characters, yet some saves under that cap come back with `400`.

The form measures the wrong unit. A Claude Tag Bundle's instructions, the guidance text held by a setup attached to Slack channels or workspaces, are limited to 10,000 bytes of UTF-8, not 10,000 characters. Emoji and accented letters take more than one byte each, so the text can pass a character count and still be too long for Update Bundle. A Python check before sending `instructions` counts the encoded size:

```python
if len(text.encode("utf-8")) > 10_000:
    raise ValueError("Instructions exceed 10,000 bytes of UTF-8")
```

The Claude Tag API is in beta and is available to Claude Enterprise organizations only.